**What remains after an agent finishes its GitHub work**

Once an agent has pushed its branch, the session's transcript is still there. Sessions in Claude Managed Agents hold state, and deleting them is up to the developer; until then, transcripts persist. The beta GitHub access feature and the endpoints it involves (`/v1/sessions`, `/v1/agents` and `/v1/environments`) are not eligible for zero data retention (ZDR). Self-hosted Managed Agents under Legacy ZDR is the sole exception.